**Ranking users by a different metric**

Without any sorting parameters, the Claude Enterprise per-user token report puts the users with the highest total tokens first. The ranking can instead follow output tokens, uncached input tokens or the number of requests, and it can run in ascending order. On the legacy Claude API endpoint `GET /v1/organizations/analytics/user_usage_report`, the metric is set with `order_by` (`output_tokens`, `uncached_input_tokens`, `requests`, or the default `total_tokens`), and the direction is set with `order` (`asc`, or the default `desc`).